The close-the-books workflow in Anthropic's Claude for small business can check a company's books against Stripe and Shopify. It flags anything that looks odd and explains the month in plain English. The point of the plain-English explanation is that the owner can pass it along to an accountant, so the owner gets both a check of the books and a readable account of the month.